**Q: I maintain SDKs in two languages and review every PR by hand. What could a GitHub trigger in Claude Code take off my plate?**

Two jobs fit a GitHub trigger on a Claude Code cloud scheduled task (formerly a routine, in research preview).

For custom code review, trigger on `pull_request.opened`. The task applies your own review checklist, leaves inline comments for security, performance, and style issues, and adds a summary comment so human reviewers can focus on design.

For a library port, trigger on `pull_request.closed` filtered to merged PRs in one SDK repository. The task ports each change to the parallel SDK in the other language and opens a matching PR, keeping both libraries in step without you re-implementing every change.